**I deployed our Inference hooks server. Is there some API call where it registers itself, or how does the first real request get triggered?**

That step goes through your administrator. In a Claude Enterprise organization (the only kind with Inference hooks), an administrator takes the public `https://` URL of your AI security server, sets it as the endpoint, and tests the connection.

The **Test connection** result reports the verdict your server sent back. If you deployed a starter server that answers each request with `{"action": "allow"}`, the result shows that allow verdict, and you have your first full round trip from Anthropic to your code and back. A starter like that also accepts unsigned requests, so signature verification still has to be added before you enforce.